**Q: Why won't the `data-consolidate` skill in Claude for Manufacturing just label a column "WO"?**

The term is ambiguous in a plant. Maintenance systems also call their repair tickets "work orders," yet a production work order and a maintenance work order are different records with different numbering. Joining one to the other produces nonsense.

To keep them apart, the skill's join-keys reference tells Claude to always disambiguate, both in output and in column naming. The permitted wording is **production work order** or **maintenance work order**, never a bare "work order" or "WO." The consolidated dataset also holds them on separate tabs, `production_work_orders` and `maintenance_work_orders`.